**Choosing where to view an MCP App's interface**

Seeing a tool's interactive UI on screen depends on the client, not only on the MCP server. A developer who tests in Claude Code gets the tool call and its result as text, with nothing drawn, even when the server correctly advertises a `ui://` resource. For the dice, chart or map to actually render, the server has to be used from a host with support for MCP Apps, and an example of such a host is the Claude desktop app.